A partner at a small advisory practice has been asked by his colleagues to find out whether an AI tool for advisors is worth a closer look. He has a free evening, no time for a scheduled call, and two questions: how does it work, and what would it take to begin?

Anthropic's webinar "Inside Claude for Financial Advisors" addresses both. It is available on demand and is a walkthrough of how Claude for Financial Advisors works and how an advisory firm can get started with it. That offering connects Claude to a firm's existing tools, with workflows for meeting prep, follow-ups, CRM updates and compliance checks. The featured speakers, all from Anthropic, are Belinda Neal, Managing Director for Financial Services; Peter Nolan, Head of Asset & Wealth Management; and Drew Parker, Financial Services Lead.